**Q: After my MCP client sends someone off to a server's URL to sign in, does it get back what they entered there?**

It doesn't. In URL mode elicitation, the Model Context Protocol (MCP) mode in which a server provides a URL for the user to open, the client only learns whether the user consented. The interaction itself stays between the user and the target site.

This is what "out of band" means for URL mode: the data never passes through the client. That property makes the mode suitable for sensitive flows such as credential entry or third-party OAuth authorization. Form mode differs, because there the client collects structured data from the user and returns it to the server.